**Q: Will Claude block a harmless post just for being off-topic, if I tell it to? Any actual results?**

It did in the Claude Cookbook recipe "Building a moderation filter with Claude" (published March 3, 2024). The prompt's guidelines, written for a rollercoaster forum, put content unrelated to rollercoasters, theme parks or the amusement industry in the BLOCK category. The recipe's code uses `claude-haiku-5-5`, and five post titles were classified this way:

| Title | Result |
|---|---|
| Top 10 Wildest Inversions on Steel Coasters | ALLOW |
| My Review of the New RMC Raptor Coaster at Cedar Point | ALLOW |
| Best Places to Buy Cheap Hiking Gear | BLOCK |
| Rumor: Is Six Flags Planning a Giga Coaster for 2025? | ALLOW |
| My Thoughts on the Latest Marvel Movie | BLOCK |

The hiking gear and Marvel titles were the two off-topic ones.